**Version 4 model IDs for streamed thinking summaries?**

*Q: Some of our services are pinned to Claude 4-generation models. Which exact IDs can stream a thinking summary? I half remember a few having date suffixes.*

Six version 4 models support streaming thinking summaries, the feature that delivers a summary of Claude's reasoning ahead of the answer:

- Opus: `claude-opus-4-8`, `claude-opus-4-7`, `claude-opus-4-6` and `claude-opus-4-5-20251101`
- Sonnet: `claude-sonnet-4-6`
- Haiku: `claude-haiku-4-5-20251001`

You remembered correctly about the suffixes. Claude Opus 4.5 is listed with `20251101` and Claude Haiku 4.5 with `20251001`, while the other four IDs have no date attached.